**`x-claude-code-compaction`**

`x-claude-code-compaction` is a Claude Code gateway hint header found on the request that summarizes the conversation during a compaction. Its value names the trigger:

* `auto`: the conversation approached the auto-compact window, or idle compaction ran in an interactive terminal session
* `manual`: `/compact` was used
* `reactive`: the API rejected a request as too long

Every other request omits it, even one writing a summary in the background ahead of a compaction. Hint headers need v2.1.273 or later and, outside direct Anthropic API connections, `CLAUDE_CODE_GATEWAY_HINT_HEADERS=1`.